Admin-level plugin provisioning is the Phase 3 (Scale) pro-tip in Anthropic's Claude adoption roadmap for financial firms. The roadmap recommends it over letting individuals install Claude plugins ad hoc. It gives three reasons: admin-provisioned plugins provide consistency across teams, security controls from the first user, and a single place to push updates when the firm improves a workflow.